**Why delegated work can bypass the worker you listed**

Listing a cheap worker for an orchestrator in Claude Managed Agents (beta) does not alone guarantee that the worker receives every task. Out of the box the orchestrator may also define its own agents, which would use the orchestrator's model, or write a program for the server to run across many agents. Those two behaviors are inline agents and workflow runs, both on by default under `multiagent_20261001`. To close them off, give `subagents.inline_agents` and `workflows` the value `{"type": "disabled"}`, as in this Python snippet.

```python
off = {"type": "disabled"}

multiagent = {
    "type": "multiagent_20261001",
    "subagents": {
        "type": "enabled",
        "inline_agents": off,
        "predefined_agents": [{"type": "agent", "id": worker.id}],  # worker: the agent created earlier
    },
    "workflows": off,
}
```